The Internal use only terms, the Commercial Terms of Service and the Service Specific Terms are examples of the agreements between an organization and Anthropic. An organization's agreement of this kind is what governs availability of Anthropic's Zero Data Retention option built on customer-owned storage. That option still carries beta status, and its name is Enterprise Frontier Safeguards (EFS).